**Q: Can I pass a country or region code like "eu" to `inference_geo` on the Claude API?**

`inference_geo`, the Messages API parameter that controls where model inference runs, takes just two values, and a European one isn't among them:

| Value | Meaning |
| --- | --- |
| `"global"` | The default. Inference may run in any available geography, for optimal performance and availability. |
| `"us"` | Inference runs only in US-based infrastructure. |

`"global"` doesn't name a location. It lets the platform use whichever geography is available. The choice also affects cost: on Claude 4.6 and later models, which are the ones that support the parameter, `"us"` is priced at 1.1x the standard rate across input tokens, output tokens, cache writes and cache reads, while `"global"` uses standard pricing.